**When the report is all anyone will read**

City council aides use a tool that compares competing vendor contracts. They read the output once and never open the originals, so a dropped point is gone for good. The developer finds Claude Opus 5.6's comparisons tight but occasionally incomplete, a rare effect of its concise style. This text in the system prompt addresses it:

```text
Do not set yourself a word, page or item target. Keep each point tight, but never shorten the work by leaving points out: the reader uses it as the full record and will not re-read the sources, so anything omitted is lost to them. Keep any summary short and let the body run as long as the material needs.
```

It rules out self-imposed length targets, keeps individual points and the summary brief, and lets the body grow. It also gives the model a reason: the output is the complete record. Anthropic's testing showed legal and research responses 25–35 percent longer and 15–25 percent costlier, so add it only where needed.